**Does the order of the two audits matter?**

A developer can go straight to repairing lost reasoning without a cost audit first. On Sonnet 5.5+, Claude Fable 5.2 and other models with preserved thinking, rewriting already-sent content invalidates later `thinking` blocks, and most such rewrites restart the Claude API's prompt cache as well. Cache hits thus usually reflect a thinking fix, and a prefix edit spotted during a search for mid-task cache-breakers is a thinking break seen from the cost side. The `/claude-api` workflows involved, `preserved-thinking-migration` and `cost-optimize`, stand side by side.